A web developer on a Claude Pro trial wants something for her laptop lid and hears that Claude Code users can get free swag this season.

Claude Code's Holiday 2026 letter offers a free sticker pack with Pro, Max, Ultra or Team, including trials and new subscribers, so her trial counts. Brilliant, a separate company, takes the orders and ships the stickers. She enters her address on Brilliant's site, under its terms, and must order by January 3, 2027. The pack is limited to one per person, for people 18 and over, while supplies last, and it ships only where Brilliant ships. The offer is void where prohibited, has no cash value, and Anthropic can end it at any time. Recipients follow their own employer's gift rules.